**Q: New to the Claude API. If I send a prompt that's bigger than the model can hold, does it just read what fits?**

No, the request fails. When the input by itself is larger than the model's context window (the total text the model can reference, up to 1M tokens depending on the model), the Claude API responds with HTTP 400 and an `invalid_request_error` saying "prompt is too long". This applies to every model.

Don't confuse it with the case where the input fits but input plus `max_tokens` is over the window. Claude 4.5 models and newer accept that kind of request. To catch an oversized prompt ahead of time, estimate its size with the token counting API before sending it.